Someone who has never had a Supermetrics account may wonder whether that rules out bringing Supermetrics' ad campaign and social media analytics into Claude. According to the plugin's page in the Claude marketplace, it does not, because no existing account with Supermetrics is needed. The plugin in question, which can be added to Claude from that page, is Supermetrics Marketing Analytics.